**Q: So with the buyer-list skill from Anthropic's Investment Banking plugin, we don't reach out to everyone at once, right? The best names go first?**

A: Right. The buyer-list skill in anthropics/financial-services splits the list into three tiers, each with its own size and timing. Tier 1 holds 5-10 buyers with the highest strategic fit, proven acquirers with a clear rationale, and they are contacted first. Tier 2 holds 10-15 buyers whose fit is good but less obvious, contacted in a second wave. Tier 3 holds 10-20 buyers who are possible but lower probability, and they are contacted if the process needs broadening.